**`actor.user_id` and List members**

`actor.user_id` on a Claude Academy enrollment in the Admin API is the member's user ID, identical to the ID that List members returns for that person. The field exists only when `actor.type` is `user_actor`, the type for a member, and the same holds for `actor.email_address`. Anthropic can add further actor types. A Python check on a parsed enrollment:

```python
actor = enrollment["actor"]
if actor["type"] == "user_actor":
    user_id = actor["user_id"]
```